Developers who update the C# client for the Claude API are meant to be able to count on the upgrade going smoothly. That goal is the reason backward compatibility gets serious attention across releases of the library. Limited exceptions exist for minor versions, covering internals not intended for external use and changes few users are expected to notice. The library in question is the Anthropic C# SDK, published on NuGet under the name `Anthropic`.